**Troubleshooting: cookies still appear on claude.ai after changing privacy choices**

*Symptom.* You clicked "Settings > Help > Your privacy choices" in the overflow menu of claude.ai, which is the place on claude.ai to control how and when your personal data is shared or used. Your browser still lists cookies for the site.

*Likely cause.* The cookies may belong to the necessary category. Necessary cookies give Anthropic's Services their basic functionality (authentication, security, and site preferences including the cookie opt-out preference), and they cannot be refused.

*Check 1: authentication cookies.* Three first-party cookies, meaning cookies that come from Anthropic itself, handle authentication on anthropic.com, claude.ai and console.anthropic.com:

| Cookie | Lifespan |
|---|---|
| `sessionKey` | 1 month |
| `sessionKeyV2` | 1 hour |
| `activitySessionId` | 12 hours |

*Check 2: security cookies from other companies.* A third-party cookie can still be classed as necessary. Stripe's `__stripe_mid` is a security cookie that lasts 1 year. Cloudflare has two security cookies, `__cf_bm` (30 minutes) and `cf_clearance` (1 year). Google's functionality and security cookies sit on `.google.com` and have various names and lifespans.

*Resolution.* When the cookie you found matches one of these names, its presence is expected, because all of them are in the category that cannot be refused. For a name that does not match, look it up in the cookie tables in the Anthropic Privacy Center to see its category.